# Pull request: separate recovery paths for three thread 400s

**Context.** Our Python chat service uses Message Threads on the Messages API (beta header `message-threads-2026-08-12`). A continue request sends only new messages and names the prior response in `previous_message_id`. A replay sends our full local history in a new request with `"thread": {"type": "create"}`. Until now the service repeated the same request on any 400.

**Change.** `plan` takes the `error.details` object and returns the name of an action:

```python
def plan(details, have_latest_id, can_wait, known_features):
    code = details.get("error_code")
    if code == "thread_already_continued":
        return "continue_from_latest" if have_latest_id else "replay"
    if code == "thread_continue_in_flight":
        return "wait_then_continue" if can_wait else "replay"
    if code == "thread_unsupported_request":
        if details.get("unsupported") in known_features:
            return "remove_feature"
        return "send_without_thread"
    return "raise"
```

**Reasoning.**

- `thread_already_continued`: the `id` we sent has been used. If we hold the latest response, we continue from its `id`. If it was lost on the way to us, a replay is the way forward.
- `thread_continue_in_flight`: a second request on the thread is still open. Two paths are valid, which are waiting for it and continuing from its `id`, or replaying.
- `thread_unsupported_request`: `unsupported` identifies the feature, but the field can be absent. A value that we don't recognize means sending without `thread`, and this function takes the same route when the value is missing.

**Risk.** These three rejections happen before the model runs, so they cost no tokens and don't alter the thread. `thread_not_found` and `thread_fingerprint_mismatch` share that property and are handled in a follow-up.